"Second-model check" names a step taken before recommending the winning version from `/claude-api hillclimb`, the loop that tunes a Claude-powered app against a fixed eval. It applies if the tuned artifact will serve more than one model. The winner is re-run once on each of the other models, and the report gives numbers per model. The reason is that failures are model-dependent, so a win measured on one model does not transfer by default.